Tenant administrator status in Claude for Government is separate from the role that a person holds inside an organization. Tenant administrators are the short list of people who manage the tenant, meaning the agency's overall deployment. An organization is a group of users under that tenant, and the role someone has within it is a distinct matter from their place on the tenant administrator list.